A policy researcher has a verdict on a claim about housing costs, but her director will ask why, and which references back it. She needs to know where in the report the reasoning and the evidence appear.

The FACT CHECK REPORT template of the `/fact-check` command, part of the research agent in Anthropic's claude-agent-sdk-demos repository, places four sections below its header of claim, verdict and confidence:

```
SUMMARY:
[1-2 sentence summary of finding]

DETAILED ANALYSIS:
[Component-by-component breakdown]

KEY SOURCES:
[List of primary sources used]

IMPORTANT CONTEXT:
[Any context needed to fully understand]
```

SUMMARY gives her a one- or two-sentence finding to open with. DETAILED ANALYSIS goes through the claim one component at a time. KEY SOURCES lists the primary sources used, which answers the director's second question. IMPORTANT CONTEXT carries whatever else a reader needs to understand the finding fully.